**Clear confirmation when the control's check passes**

The clear confirmation on the Security posture page in claude.ai has one special case. The attestation has the value Accepted risk or Failed, is on an automatic control, and carries a note that it is not in effect because the control's check passes. Here the confirmation does not depend on the refusal message you got. It says that any comment saved with the attestation will be deleted and that clearing cannot be undone, and it does not add the sentence about a comment that could not be loaded. For an accepted risk, it says "reason" in place of "comment."